Most evenings, Marcus answers newcomers in the Model Context Protocol (MCP) Discord, and he often calms heated threads by asking people to cool down. He has no tools to act when someone ignores him.

The Community Moderator role fits this work. It covers Code of Conduct enforcement and incident handling, and it grants moderation tools on Discord and GitHub Discussions, including the ability to warn, mute or temporarily ban users for Code of Conduct violations. Marcus must hold Member status first. He then needs 1 Core Maintainer or Lead Maintainer as sponsor, and that same sponsor approves the appointment. An ordinary Member or Maintainer cannot fill the sponsor slot. Marcus can open a nomination issue in the MCP specification repository himself, but the Core or Lead Maintainer still has to confirm support in the thread and record the decision.